**I've shipped several Unity projects, but this is my first with the Zoom Video SDK. Once the SDK fires a callback, what does the Zoom Plugin say to do with it?**

Turn it into an explicit change of Unity state. The Zoom Plugin, a partner-built Claude plugin for planning, building and debugging Zoom integrations, puts the recommendation in its Video SDK Unity design guidance: "Convert SDK callbacks into explicit Unity state updates."

The plugin's architecture shows the route those callbacks take. The Zoom Video SDK Unity Wrapper emits them, they flow to the Session Manager Script (the central script that calls the wrapper), and the Session Manager updates the Unity scene and UI.